# Phrasebook for the MCP tunnel client's log

The tunnel client is the part of a Claude Enterprise MCP tunnel stack that connects to Anthropic. The entries below translate four terms and messages from its log.

**`relay`.** This is the log's name for Anthropic's tunnel endpoints.

**`relay disconnected, reconnecting`.** Translation: one connection closed and the client is reopening it. Anthropic can close a connection at any time, for example during its own deployments, so the line is expected. The client reconnects unaided, and new requests travel over another open connection. Three signs turn it into a real problem: the `attempt` value keeps rising, all connections stay down for more than 1 minute, or a pod stops being Ready. In those cases, treat it as a client that never connects, run the `doctor` command and fix the failing check. On Helm, with a pod that isn't Ready but whose status is `Running`:

```bash
kubectl -n mcp-tunnel exec <pod> -c tunnel-client -- \
  /tunnel-client doctor --config /etc/tunnel-client/config/tunnel-client-config.yaml
```

**`exceeds limit 100`.** Translation: you have passed the route limit. You can remove routes, move some of them to another tunnel, or ask your Anthropic account team about the limit.

**`is below minimum supported version`.** Translation: the release is too old. The remedy depends on the tunnel. A research preview tunnel on a release before 3.0.0 needs the upgrade from research preview, and any other tunnel needs an upgrade to the latest release. The upgrade from research preview also resolves `invalid credential` on a research preview tunnel for chart 2 or earlier, which is marked "This is a beta tunnel".